**Q: I tried `client.agents.create(...)` in the Anthropic Python SDK because I assumed Managed Agents was generally available. Where do these methods live?**

Look under `client.beta`. Claude Managed Agents, async tools included, is still in beta, and its beta header is `managed-agents-2026-04-01`. In the Python SDK, agents are under `client.beta.agents` and sessions under `client.beta.sessions`. These are typical entry points:

- `client.beta.agents.create(...)` creates an agent.
- `client.beta.sessions.events.send(...)` sends events, such as user messages or tool results, to a session.
- `client.beta.sessions.events.stream(...)` opens a session's event stream.

The client itself is the ordinary one:

```python
from anthropic import Anthropic

client = Anthropic()
```